**What happens when the advisor runs out of tokens mid-advice?**

*Chatty question, sorry. I put a tight `max_tokens` on the advisor tool in the Claude API, and now I'm wondering: if the advisor hits it, do I find out? And does my main model just get chopped-off advice with no clue?*

Both of you are told. With the advisor tool (beta, `advisor_20260301`), `max_tokens` on the tool definition bounds the advisor model's thinking plus text per call. When the advisor reaches that cap, the result block carries `stop_reason: "max_tokens"`, which your code can check. Separately, a truncation note is appended to the advice seen by the executor, the request's main model, so the cut is flagged in the guidance itself.